Keeping the reasoning behind a stock position current means following key data points, catalysts and thesis milestones as they accumulate. For portfolio positions and for names on a watchlist, Anthropic's anthropics/financial-services repository on GitHub handles this work with a skill called thesis-tracker. It is part of the equity-research vertical plugin, and its file path is `plugins/vertical-plugins/equity-research/skills/thesis-tracker/SKILL.md`.